# Decision guide: 64,000 or 128,000 output tokens for a Claude coding agent

Once a 16,384-token output cap (the per-turn token ceiling) has been ruled out, the remaining choice is how high to go. The evidence here is Anthropic's internal benchmark of about 130 repository tasks: a plain API agent loop, a single attempt per task, safety refusals scored as failures.

**How often does a turn need more than 64,000 tokens?** With the cap at 128,000:

- Claude Opus 5.5: never; its longest turn was about 61,000 tokens.
- Claude Fable 5.1: 2 turns of 14,331, one of which reached 128,000.
- Claude Fable 5.2: 7 turns of 17,750, including turns from attempts that were canceled and rerun.

**For Claude Opus 5.5** (default effort `medium`, September 19, 2026), moving from 16,384 to 64,000 lifted the solve rate from 57.6% to 75.6% and cost per attempt from $3 to $4 USD at list prices. The 128,000 run solved 68.9%. Do not treat that as a reason to avoid the larger cap: neither run had an attempt cut off, so the cap cannot account for the difference.

**For Claude Fable 5.2** (`high`, its default on the Messages API; 133 tasks scored per cap), the same move took the solve rate from about 20% to 77.4% and cost per attempt from $6 to $19 USD at list prices. Doubling the cap to 128,000 gave 78.2%.

**Limits of the evidence.** The 64,000 and 128,000 figures for both models are single runs. In their runs, a turn that hit the cap ended the whole attempt. Separate versions of the grading code scored Opus 5.5 and Fable 5.2, so compare caps within a model more readily than across the two.